To score an AI agent on a core process, an investment team can compare the agent's results with a human baseline or with a desired output, using a test set drawn from work the team really did. Each core process gets such a test set. Scored tests of this kind are called evals, and Anthropic's guide "The AI investment firm" lists building them under the practice "test agents on the team's work."